**Our dashboard tracks MultiEdit calls as a sign of heavy editing, but the unified sessions number is stuck at 0. Is tracking broken?**

Tracking is fine; the tool is gone. Claude no longer has a multi-edit tool, so in the List User Activity response (`GET /v1/organizations/analytics/users`, Claude Enterprise plan, `read:analytics` scope) you should expect `chat_cowork_unified_metrics.sessions.multi_edit_tool_count` to be 0 whenever it isn't null. Every edit is now made as its own Edit tool call, and those calls are counted in `edit_tool_count` and `file_edit_count` in the same `sessions` object. Point the dashboard at those two fields to follow editing done while members had Chat and Cowork unified (Cowork's features inside claude.ai chat) turned on.